Guests at a ski resort message a concierge bot in two rhythms: rapid back-and-forth at the front desk, and slow threads where someone replies after twenty minutes on the slopes. The developer wants the long resort guide reused in both cases and needs the exact syntax.

Prompt caching on the Claude API uses a `cache_control` breakpoint on a content block. It has two forms, which differ in TTL, the time an entry stays alive:

```json
"cache_control": {"type": "ephemeral"}
```

```json
"cache_control": {"type": "ephemeral", "ttl": "1h"}
```

The first gives the default 5-minute TTL, and the second gives a 1-hour TTL. The type is `ephemeral` in both. Requests that share the prefix and start under 5 minutes apart keep the default entry warm. Gaps of 5 to 60 minutes are the window for `"ttl": "1h"`, whose writes cost 2× base input price instead of 1.25×.